A data-cleanup service for an online shop replies "allow" to every tool call it sees in the event stream. Some replies work, but many come back as HTTP 400, among them one meant to push through a file deletion that the server had refused.

Claude Managed Agents accepts a `user.tool_confirmation` event only for a call that is actually asking for approval. The outcome of the permission check appears in the tool-use event's `evaluated_permission` field, as `"allow"`, `"ask"` or `"deny"`. A confirmation for an event whose value is anything other than `"ask"` is rejected with a 400.

That covers the refused deletion. Under the `auto` permission policy, where the server evaluates each call, a server denial is beyond the client's power to override. The fix is to check `evaluated_permission` first and send confirmations only when it equals `"ask"`.